**Q: Could someone paste a complete, working example of a system prompt for an agent that uses dynamic workflows? I learn best by copying.**

This Python example creates a contract reviewer in Claude Managed Agents (beta):

```python
agent = client.beta.agents.create(
    name="Contract Reviewer",
    model="claude-opus-5-6",
    system="You review contracts. When you're asked to review more than a few contracts, start a workflow run that reads them in parallel and combines the findings. Review one or two contracts yourself, without a run.",
    multiagent={"type": "multiagent_20261001", "workflows": {"type": "enabled"}},
)
```

The prompt has three sentences. The first states the job. The second says when to start a run (more than a few contracts) and what the run does (parallel reading, then combined findings). The third keeps small requests out of runs. A workflow run is work that the agent spreads across several agents, and each of them uses tokens.